Swapping in a new token for a GitHub repository attached to a Managed Agents session (beta) takes one curl command against `api.anthropic.com`. Set `$SESSION_ID`, `$RESOURCE_ID` and `$ANTHROPIC_API_KEY`, then replace `ghp_exampletoken` with the real value:

```bash
curl https://api.anthropic.com/v1/sessions/$SESSION_ID/resources/$RESOURCE_ID -H 'Content-Type: application/json' -H 'anthropic-version: 2026-10-21' -H 'anthropic-beta: managed-agents-2026-04-01' -H "Authorization: Bearer $ANTHROPIC_API_KEY" -d '{"authorization_token": "ghp_exampletoken"}'
```

This is the Claude API's Update Session Resource endpoint; rotation is currently limited to `github_repository` resources.